Renovation projects drag on for months, and a home-remodeling coach app keeps each homeowner in a single ever-growing chat. The developer trims old messages with a home-made script and hopes to delete it after moving to Claude Fable 5.2 on Amazon Bedrock.

The Claude Platform feature he has in mind is compaction, which is in beta on Bedrock in general. That status doesn't settle the matter for Claude Fable 5.2 or Claude Mythos 5.2, which Bedrock serves on `bedrock-runtime` only. Anthropic's docs list neither model on Bedrock for these four:

- on-demand compaction
- background compaction
- keep-tail compaction
- the tool runner compaction helper

His app should not count on any of them in this combination. He can keep the script as his own approach or look at the first-party Claude API surface, where compaction is in beta.